A Windows administrator at a manufacturing company has a PowerShell script that adds company options whenever someone opens a secure shell connection. She plans to have Claude Desktop go through the same script when engineers work on the factory's build servers.

That plan won't work as written. For SSH remote sessions on Windows, Claude Desktop uses a wrapper for `ssh` only if the program is an `.exe` file. It doesn't run a `.bat`, `.cmd`, or `.ps1` wrapper. The restriction applies both to a wrapper placed first on the user's `PATH` and to one named in `sshClientPath`, the setting that pins the `ssh` program by absolute path (Claude Desktop 1.46388.1 or later). Her `.ps1` script would have to be replaced by an `.exe` program, and before pinning anything on Windows she should check which clients can be named in `sshClientPath`.